To decide whether to drop a queued session ID after the Claude Compliance API returns the 404 `Local session not found.`, see whether the session is still listed. An unlisted local session (one run on a user's machine) has no retrievable transcript, because it passed retention or left the organizations your key can read; take it out of the queue. The list comes from `GET /v1/compliance/apps/sessions/local`.